Certificate rotation on an MCP tunnel (research preview, Claude Platform) replaces the registered CA certificate without downtime when the steps run in this order:

1. Register the new certificate alongside the old one, which stays active.
2. Redeploy your proxy with the new key pair.
3. Confirm that traffic is flowing.
4. Click **Revoke** on the old certificate's row in the Claude Console.

The overlap is possible because a tunnel holds up to two active certificates. Afterwards the old one remains visible in the list, marked with a **Revoked** badge.